**2025-03-26, 2025-06-18, 2025-11-25**

These three dates identify versions of the authorization specification in the Model Context Protocol (MCP). They matter to a developer who is building an MCP server with OAuth 2.0 sign-in and wants to know which authorization rules Claude will apply when it connects. The set of 2025-03-26, 2025-06-18, and 2025-11-25 is what Claude's OAuth client follows, and specification version is one of the items to verify in an OAuth setup for Claude.